You may already use `--transform` in the `ant` CLI to pick a field such as `id`, and `--format` to choose an output form such as `jsonl`. When the Claude API answers with an error, the same two controls exist under names with an `-error` suffix. Extracting part of an error response is done with `--transform-error`, for example `--transform-error error.message`, and the format of an error response is set with `--format-error`.